**Where does `defer_loading` come from?** *It came up while we were chasing invalidated thinking blocks, so I took it for a thinking option.*

It isn't a thinking option. `defer_loading` is part of tool search on Claude Platform, and Anthropic covers it together with search on the tool search tool page:

`https://platform.claude.com/docs/en/agents-and-tools/tool-use/tool-search-tool`

Tools do come up in preserved-thinking work, because on models such as Claude Fable 5.2 each `thinking` block's `signature` records the set of `tools` in the conversation that produced it. Keep the vocabulary apart, though. `prefix_mismatch_behavior` and `input_transformations` go with the prefix check, `tool_addition` and `tool_removal` go with mid-conversation tool changes, and `defer_loading` goes with tool search.